**Avoiding a 400 when archiving a session right after streaming**

Python code that streams a Claude Managed Agents session to the end of a turn and archives it immediately can get a 400 error. The cause is timing: the server-side status on the session record may still say `running` for a moment after the stream reports `session.status_idle`. The fix is to wait for the status to settle before archiving, which the Claude Cookbook helper `wait_for_idle_status` (in `utilities.py`) does by polling `sessions.retrieve`. Here `session`, `env` and `agent` are the objects created for the run:

```python
from utilities import wait_for_idle_status

wait_for_idle_status(client, session.id)
client.beta.sessions.archive(session.id)
client.beta.environments.archive(env.id)
client.beta.agents.archive(agent.id)
print("archived")
```